While porting a lab-automation client to the newer MCP design for background jobs, Daniel searches for the call that waits for the final answer and cannot find it.

It is gone on purpose. SEP-2663, the Model Context Protocol Tasks Extension proposal created on 2026-04-27, removes `tasks/result`, the method from the experimental `2025-11-25` tasks feature that blocked until an operation completed. The polling lifecycle is consolidated into two methods: `tasks/get` and the newly added `tasks/update`. Daniel should drop his `tasks/result` call and build his polling flow around those two. The `Task` shape already carries the status, any in-progress server-to-client requests, and the final result or error, so no separate blocking call is needed to obtain the outcome. SEP-2663 is preserved as the accepted design, and the current MCP specification and changelog give the authoritative requirements.